**Can you give me a concrete picture of how someone would move between Claude in Chrome and the desktop app on one task?**

Anthropic illustrated this with a budget spreadsheet when it announced the Claude Cowork side panel on August 12, 2026. Suppose you need invoices from several vendor portals. You ask Claude in Chrome, the browser extension, to collect the amounts and dates. It opens the tabs, reads each invoice, and builds the spreadsheet. Later you pick up the same session in the Claude desktop app, where you can add files from your computer, or import last month's budget and ask what has changed. The context carries across both surfaces because the side panel and the desktop app share one Cowork session.